In its ingest step, the customer-inquiry-intake skill of Claude for Manufacturing has Claude search `## Open inquiries` on the Open work page for the RFQ (request for quotation) reference, or the customer and part, before building an intake form. If the inquiry is listed, Claude resumes that form at its `paused_at_step` instead of starting a new one, and the reply's first line says so, for example: "Picking up EH-RFQ-0912 from your Open work page, paused at step 5." An answer pasted into a new chat with nothing attached suffices to resume.